**Q: After client calls I end up with messy notes full of follow-ups. Could I hand those notes to Claude and get proper GoHighLevel tasks out of them, or do I have to enter each one myself?**

Meeting notes work as input. The `add-tasks` skill in the Task Manager for GoHighLevel plugin adds one or several GoHighLevel tasks from plain words, meeting notes or a message. Each task gets a customer, date, time and owner. The tasks are added after approval, so they are created once you agree. The skill is meant for requests such as "remind me" or "add a task or to-do".